**Repeating the same interface tests after every code change**

Manual testing can miss issues, and the tests need to be run again whenever the code changes. Claude can help with both, finding problems a person might overlook and repeating an identical set of tests consistently after each change. Results that matter should still be confirmed by hand. These two strengths are the main reason to do QA testing with computer use, the feature that lets Claude control a desktop like a human would.